**Will Anthropic sell my shared Claude chats or use them for marketing?**

No third party can buy from Anthropic the personal data in chats or coding sessions that a consumer user shares to help improve Claude, and that data is not used to market or sell anything to people. Profile building and contacting people are ruled out as well. Making Claude better for everyone is the sole purpose. This is Anthropic's use limitation on model improvement data for Claude Free, Pro and Max, and for Claude Code under those accounts.